**Reporting organization-wide availability across a mixed plugin inventory**

A dashboard that shows the organization-wide installation value of each Claude Enterprise plugin will have empty cells for anything a member owns, because the Plugins API returns `null` for both relevant fields on those plugins. Rows for organization-owned plugins can show two things: the value that applies across the organization, and whether the marketplace's default supplies it. The first is read from `organization_installation_preference`, and the second from `organization_installation_preference_inherited`.